**Two support tickets about blocking tool calls: Ruby and Python tool runners**

Both tickets concern the Claude SDK tool runner (beta), which yields each assistant message before executing tools. Both developers tried a take-over, meaning they answered the tool calls from the loop by sending the assistant message and the `tool_result` blocks themselves.

**Ticket 1 (Ruby): "The tool is blocked, but the loop ran past `max_iterations`."**

The take-over works: in Ruby, `feed_messages` inside `each_message` keeps the function from running. Those turns are simply invisible to `max_iterations`. Add a counter:

```ruby
denied_turns = 0
runner.each_message do |message|
  next unless deny?(message)             # your own check
  tool_results = declined_results(message) # one tool_result per call
  runner.feed_messages({ role: "assistant", content: message.content }, { role: "user", content: tool_results })
  denied_turns += 1
  break if denied_turns >= 3
end
```

**Ticket 2 (Python): "I appended my own results and the tool executed."**

`runner.append_messages(message, tool_results)` does not prevent execution in Python. Leaving the loop does, but the call stays pending, so close the runner first:

```python
for message in runner:
    if deny(message):  # your own check
        runner.close()
        break
```

To decline a call and keep the conversation going, gate inside the tool function and return a "user declined" result.

**Why the tickets differ.** The effect of a take-over is specific to each SDK. Ruby and Java stop the function. TypeScript and PHP stop it provided every call receives a `tool_result`. Python and C# run it regardless, and Go offers no take-over.